**Q: I'm writing my own stream handler for Claude's `POST /v1/messages` endpoint. What's the list of stream event types I need to switch on?**

The `RawMessageStreamEvent` union in the Claude Messages API has six members, each identified by its `type` field. Three concern the message as a whole:

- `message_start` (`RawMessageStartEvent`)
- `message_delta` (`RawMessageDeltaEvent`)
- `message_stop` (`RawMessageStopEvent`)

The other three concern individual content blocks, and each carries an `index`:

- `content_block_start` (`RawContentBlockStartEvent`)
- `content_block_delta` (`RawContentBlockDeltaEvent`)
- `content_block_stop` (`RawContentBlockStopEvent`)

Plan for failures separately. Once the stream has started, the response status is already 200, so a later error arrives through the stream without a status of its own. Identify it by `error.details.error_code` if present, and by `error.type` otherwise.